**Assigning seat tiers and roles by directory group**

*Q: Can I give people seat tiers and roles by group in Claude for Government instead of one by one?*

Yes, once directory sync (SCIM provisioning) is connected. An organization's admin view then includes Group mappings under People. There you map directory groups to seat tiers, which decide model access and usage, and to roles, which decide what a member can manage. Provisioned members then show their mapped seat tier and role on the Users page.

Take care with the first role mapping. Start with a group that holds all of your Owners and no one else, and map that group to Owner. While sync is connected, a role or tier set by hand can be overwritten, so make lasting changes in the directory or in the group mappings.